**Zoom Video SDK, Windows: which calls for camera and audio controls?**

Two helpers on the root `IZoomVideoSDK` object cover them. Camera features go through `sdk->getVideoHelper()`: `startVideo()` and `stopVideo()` turn your camera on and off, `switchCamera(deviceId)` changes the camera, and `getCameraList()` lists the cameras. Audio features go through `sdk->getAudioHelper()`: `startAudio()` starts audio, `muteAudio(user)` and `unmuteAudio(user)` take a user object, and `getMicList()` and `getSpeakerList()` list the microphones and speakers. These paths appear in the feature table of the singleton hierarchy guide in the partner-built Zoom plugin.

```cpp
sdk->getVideoHelper()->switchCamera(deviceId);
sdk->getAudioHelper()->muteAudio(user);
```